**Won't the Managed Agents event stream drop if the agent goes quiet for a while? I figured I'd need to reconnect after every burst of events.**

The connection is designed to stay open. In Claude Managed Agents, `GET /v1/sessions/{id}/events/stream` is a long-lived Server-Sent Events (SSE) connection that delivers a session's events in real time as they happen. Between events, the server sends periodic heartbeats, and their purpose is to keep the connection alive.

So treat it as an ongoing stream that you keep reading, and don't expect a finite response body. In the Python SDK, the matching method is `client.beta.sessions.events.stream()`. If what you want is a response that comes back right away, use the paginated list at `GET /v1/sessions/{id}/events` instead.